A CMEK (customer-managed encryption key) attachment on Claude Platform binds an AWS KMS key to a workspace for good. Neither removing the key from that workspace nor replacing it with a different key is possible after the attachment is made. Deleting the key has a further consequence: Anthropic has no way to recover the data that the key protects.